**Recovering a session whose model Agent Platform rejects**

If Google Cloud's Agent Platform (formerly Vertex AI) won't serve the model your Claude Code session is on and the request fails as a result, you can move that session by hand in three steps:

1. Run `/model`.
2. Highlight a model that your project and region both offer.
3. Press `s`, which applies the switch to this session.